**Central usage tracking, budgets, and authentication for Claude Code**

Suppose an organization wants to track Claude Code usage across all its teams centrally, apply its own rate limits or budgets, or manage authentication centrally. Each of these goals calls for a service that sits in the path from Claude Code to the cloud provider and handles both routing and authentication. That intermediate service is an LLM gateway, which Claude Code reaches through a base URL environment variable such as `ANTHROPIC_BASE_URL`.